**Q: Our TypeScript MCP server on SDK v1 still calls server.tool() in a few places. A teammate says that's deprecated and we should move to registerTool. Is she right?**

She is. The Node/TypeScript guide in Anthropic's mcp-builder skill, which covers v1 of `@modelcontextprotocol/sdk`, says to use modern APIs only. The methods it tells you to use are `server.registerTool()`, `server.registerResource()` and `server.registerPrompt()`. On its do-not-use list of old, deprecated APIs are `server.tool()`, `server.setRequestHandler(ListToolsRequestSchema, ...)` and manual handler registration, so check for those last two as well while you are updating the code. The guide's reasoning is that the `register*` methods provide better type safety and automatic schema handling, and it names them the recommended approach.